**Q: We run deployments unattended. How do I stop a session from overspending, and what can make that setting fail?**

Set `budget` on Create Deployment (`POST /v1/deployments`, Managed Agents beta on the Claude API). It's an enforced spend ceiling that is copied onto each session at session-creation time. The parameter is optional, and omitting it leaves sessions uncapped. The amount is in cents, so this caps each session at $5:

```json
{
  "budget": {
    "type": "limit",
    "max_list_cost": { "amount": "500", "currency": "USD" }
  }
}
```

The request is rejected if the deployment agent's model has no public list price. A multiagent roster is re-validated in full each time the deployment fires and copies the cap, and that check fails closed in the same way.